**Company documents, categories and keywords through Claude**

Company documents get four dedicated tools in a plugin that connects to Aiera's financial data APIs. Finding documents goes with `find_company_docs`, and getting a single one goes with `get_company_doc`. Categories and keywords each have a tool of their own, `get_company_doc_categories` and `get_company_doc_keywords`. All four appear in the tool list of the Aiera plugin in the Claude marketplace, which has 18 tools in total.